A system that converts natural language to SQL can face two different needs, and the Claude Cookbook's Text to SQL guide of September 23, 2024 assigns a technique to each. When the database or its schema is more complex, the guide turns to Retrieval Augmented Generation, abbreviated RAG. When the aim is to iterate on a query that Claude has already produced, the technique is called query self-improvement. The Claude model configured for the guide is `claude-sonnet-5-5`.